Not every quiet session on a Claude Code self-hosted runner is treated as idle. A turn waiting on an MCP server's `elicitation/create` request is one such case, and the session holds its slot beyond the time given to `--release-idle-session-min`, which releases idle sessions only. To put a limit on these sessions as well, start the runner with a second flag, `--kill-session-after-min`. Self-hosted environments run cloud sessions inside your network and are in public beta on the Team and Enterprise plans.